Before a portfolio review, a senior associate has to tell her principal exactly which files will land in the meeting folder for a post-acquisition plan. When Claude follows the value-creation-plan skill in Anthropic's anthropics/financial-services repository (private-equity plugin), Step 6 defines two deliverables. The first is a Word document or PowerPoint with six parts: a one-page executive summary, an EBITDA bridge chart, value creation lever detail at one page per lever, a 100-day plan timeline, a KPI dashboard, and an accountability matrix showing who owns what. The second is an Excel model backing the EBITDA bridge, which is the walk from current to target EBITDA. A plan with eight levers would carry eight pages of lever detail. The repository's README states that outputs are staged for human sign-off and that users are responsible for verifying them.